**Checking for a badge or a course name in Claude Academy data**

Whether a member holds a Claude Academy course's badge, and since when, shows in one field of the enrollment that the Admin API returns: a time means they earned it then, and `null` means they don't have it. That field is `badge_issued_at`. A report that displays course names has another null to handle. The English name is missing for any course not offered to your organization, in which case `course_title` comes back as `null`.